Keeping documentation accurate and up to date from inside a conversation with Claude is the stated purpose of one connector in the Claude marketplace. Its tagline reads "Search, read, and edit your documentation", and its listing says users can do this upkeep without leaving their conversations. That connector is Mintlify, and it works by connecting Mintlify to Claude.